**My desktop agent quits as soon as it sees any text from Claude, and tasks end half done. What should it be checking?**

Look at `stop_reason`. With the computer use toolset (`computer_toolset_20260801`) on the Claude API, a `stop_reason` of `tool_use` means the response holds calls to member tools such as `left_click` or `screenshot`. Your application must run them, answer them and call the API again. A response like that can include a `text` block next to the calls, which is probably what trips your check.

The task is over when the model, for example `claude-opus-5-6`, examines the tool results, determines that no further action is needed and returns a text response to the user in place of another tool use request. Keep looping for as long as `stop_reason` comes back as `tool_use`.